**Q: We host our own workers for Claude Managed Agents (beta). I figured a worker failure would show up as an error event, so a quiet `requires_action` must be something else. Correct?**

Not necessarily. On a self-hosted environment, a worker that fails its claimed work item, for example on a memory-store mount error, leaves the session `idle` with `stop_reason: requires_action` and no error event. That combination can therefore mean the worker failed.

Sending `user.interrupt` re-queues the work so that the next worker claim picks it up. In TypeScript:

```ts
await client.beta.sessions.events.send(sessionId, {
  events: [{ type: 'user.interrupt' }],
});
```

On other idle sessions the same event is normally a no-op.